**`ca.crt` and the CA key: which one goes to the Owner**

`ca.crt` is the certificate file of the certificate authority (CA) that issues your own server certificates for a Claude Enterprise MCP tunnel. That CA must be dedicated to the tunnel and meet the CA certificate requirements. Send `ca.crt` to an Owner or Primary Owner, and keep the CA key secret. In claude.ai, the Owner opens the tunnel's page from **Organization settings > Tunnels** and adds the file with **Add certificate**. The task also requires OpenSSL 3.